**Q: So this one's puzzling me. I exported a fresh `ANTHROPIC_AUTH_TOKEN`, I know it's valid, and the Anthropic SDK still gets a 401 from the Claude API. Shouldn't the token take priority?**

It doesn't. When both `ANTHROPIC_API_KEY` and `ANTHROPIC_AUTH_TOKEN` are set, the API key wins over the token, and some older major versions of the SDK send both headers. A stale key left in your environment therefore causes a 401 `authentication_error` even though the token is valid.

Unset whichever variable you don't mean to use. For your case, where the token is the intended credential:

```bash
unset ANTHROPIC_API_KEY
```

If you wanted key authentication instead, unset `ANTHROPIC_AUTH_TOKEN` and make sure `ANTHROPIC_API_KEY` holds a key that hasn't been revoked or deleted.